**Briefing: Bain & Company and Anthropic's global partnership**

On August 25, 2026, Bain & Company and Anthropic announced a global partnership. Its stated purpose is to help enterprises move from experimenting with AI to running deployments that produce measurable business results.

*Bain's standing in the partner program.* With the announcement, Bain joined the Claude Partner Network, Anthropic's partner program, as a Global Premier partner. Global Premier is the network's top tier, and a firm needs 1,000 certified practitioners to qualify for it.

*Scope of the joint work.* The two firms said they would work together on client engagements spanning three areas:

- AI strategy
- technology modernization
- AI-enabled operations

*Status on the day of the announcement.* Joint client work did not begin with the announcement. Bain and Anthropic were already working together on client engagements across multiple industries by then.

*Outlook.* As the partnership develops, the firms expected to expand their collaboration wherever the highest-value opportunities exist. That statement was an expectation held by the two firms in August 2026, and it was phrased in terms of where value lies rather than as a list of named sectors.

In short, Bain holds the highest tier of the Claude Partner Network, the collaboration covers strategy, modernization and operations, and its aim is measurable results for enterprise clients.